A release engineer has written a shell script that spots badly named files, and he has wired it into his Cowork plugin so it runs on an event. He now needs to know how the script tells Claude to stop. A script run this way is a command hook, the hook type meant for deterministic checks. According to the component schemas of the create-cowork-plugin skill in Anthropic's knowledge-work-plugins repository, command hooks return JSON to stdout with a `decision` and a `reason`:

```json
{
  "decision": "block",
  "reason": "File write violates naming convention"
}
```

There are three possible decisions: `approve`, `block` and `ask_user`. The last one asks for confirmation. His script can print `block` with a reason for a bad name, `approve` for a good one, and `ask_user` when he would rather have a person confirm.